Organization admins can resolve a blocked attempt to create a Claude Developer API key in three ways: change your role, change the key creation settings, or create a service account key for your workload. Ask one for help when **Create key** is missing in the Claude Console, when it is disabled, or when the Console says you don't have permission.